Sending credentials and honoring a retry hint are two header-level jobs that need no renaming when OpenAI SDK code is aimed at the Claude API. Anthropic's compatibility layer, intended primarily for testing and comparing model capabilities rather than as a long-term production solution for most use cases, handles both OpenAI headers with full support. An HTTP wrapper that manages its own authentication goes on using `authorization`, and one that manages its own retries goes on reading `retry-after`.